A shipyard's maintenance-log summarizer, written in Python, reaches the Claude API through an internal relay. The relay checks a staff token, and the API behind it checks a key. Under `anthropic` v1 the developer passed both to the constructor, but v2 (API version `2026-10-21`) raises `ValueError` for that.

In v2 the token becomes the client's single credential, and the key travels as a header set by hand:

```python
client = Anthropic(
    auth_token=token,
    default_headers={"X-Api-Key": key},
)
```

The relay needs a change too. The Claude API expects one credential for each request, so a gateway that authenticates callers with a token must remove its `Authorization` header before forwarding. The request then arrives with only `X-Api-Key`, which the API still accepts as a place for the key.